**Lifecycle of `.claude/plugin-name.local.md` files**

`.claude/plugin-name.local.md` files, which hold per-project settings and state for Claude Code plugins, are user-managed in the pattern described by Anthropic's `plugin-settings` skill. The skill states their lifecycle as "User-managed (not in git, should be in `.gitignore`)". Such a file therefore stays out of the project's git history, and the user is the one who looks after it.